**Why a mod test run says "nothing ran"**

When `claude plugin test` fails with `declares no test(): nothing ran`, one of the Claude Code mod's test files contains no `test()` call, and every test file needs at least one. The `test` function comes from the test kit, which a test file imports from `claude-code/testing`. Location is flexible, since any spot in the plugin directory will do, for example `first-mod/tests/`. The naming rule is that the filename ends in `.test.ts`, so a typical file is called `first-mod.test.ts`.